**I asked `/claude-api latency-optimize` what else we could do, since streaming and caching are already in, and it went digging through our logs first. Doesn't it believe me?**

It skips re-teaching what you already do, but having a feature in the code differs from having it work. Before looking past streaming and prompt caching, it checks the code or logs for evidence, for example cache reads above zero on your Claude API calls. If caching isn't producing reads, a list of further options would overlook that. Once those features check out, it lists the remaining changes that fit your workload, one line each. Any paid lever that fits comes last, marked as costing more. As with any question, it changes nothing and closes with one priced offer to measure.